To pick a token cap for a garden planning app, the developer measured a typical planting calendar in JSON and set the cap slightly above that size. Calendars keep arriving unfinished.

That measurement misses part of what `max_tokens` covers when structured outputs (schema-constrained JSON) are used on the Claude API. Thinking tokens, which the model spends reasoning, count toward the limit, and many models have thinking on by default. Output that the response never returns can use up the limit as well. The visible calendar is only a share of the total.

Claude Platform's guideline is to leave room for about twice the expected output, thinking included. If the calendar and its thinking are expected to take around 3,000 tokens together, `max_tokens` should be near 6,000. A response that still has `stop_reason: "max_tokens"` needs a retry with a higher value.